Claude Cowork sessions run remotely, a capability that Anthropic described as being in beta in its July 7, 2026 changelog entry on claude.com. Because a session runs remotely, the user's laptop does not have to stay open for it to proceed. Anthropic put it this way: "Close your laptop and the work carries on."